**Q: How do I read the footer? I see "Executed on" and a tab list, but which is which?**

The API appends this Tab Context footer from your `browser_state` block in the browser use tool (`browser_toolset_20260801`) on the Claude API:

```text
Tab Context:
- Executed on tab_id: tab-1
- Available tabs:
  • tab_id tab-1: "Documentation" (https://example.com/docs)
  • tab_id tab-2: "Pricing" (https://example.com/pricing)
```

`Executed on` identifies where the call ran. If the call's input included a `tab_id`, that value is used; if not, the active tab is named. Below it, each line gives a tab's ID, its title in quotes and its URL, and none carries a `(current)` marker. With an empty `tabs` list and no `tab_id` on the call, there is no tab to name, so the footer is omitted.